After his company switched to a different identity provider for its build jobs, Kenji wanted to point an existing Anthropic login rule at the new one with a one-line edit.

The line in question is `issuer_id` on `anthropic_federation_rule`, a resource of the public beta Anthropic Terraform provider that binds an external OIDC identity to Anthropic. The argument holds the tagged ID of the federation issuer:

```terraform
issuer_id = "fdis_01SDCCSbTxrXDpWc1phhtcfK"
```

This value cannot be updated in place. Changing it replaces the resource, meaning Terraform destroys the rule and re-creates it. Kenji also has to account for `deletion_protection`, which defaults to `true` and makes Terraform refuse to destroy or replace the rule. He must set it to `false`, apply that change first, and only then change `issuer_id`.